**Q: I assume the sequences behind Basecamp Research's EDEN model can't be traced back to where or how they were collected. With a dataset that large, surely provenance gets lost?**

Basecamp Research says otherwise. BaseData is the dataset that EDEN, the company's biological foundation model, is trained on. According to Basecamp Research, every BaseData sequence is collected under informed-consent and benefit-sharing agreements. The company also states that each sequence is traceable to country-specific collection permits. The claim applies to every sequence in a dataset that the company says was gathered across 200+ sampling expeditions in 30+ countries. These provenance statements are Basecamp Research's own and appear in the Claude marketplace listing for the EDEN by Basecamp Research connector.